`scope` resolves an ambiguity in how Anthropic's Admin API describes API keys. On version `2023-06-01`, `workspace_id` is `null` for a Default Workspace key and also for an all-workspaces key. On `2026-10-21`, list, retrieve and update responses drop `workspace_id`: a key belonging to a workspace, even the Default Workspace, has that workspace's real ID in `scope.workspace_id`. A key covering all workspaces has no `workspace_id` and looks like this:

```json
"scope": {"type": "organization"}
```

The list endpoint's `workspace_id` filter has not changed.